A newcomer to a Java pet-adoption matching service is filling in the Claude client builder like a form. She spots three methods about secure connections and asks what to put in them, assuming that a production app must set everything.

For most applications on the Anthropic Java SDK, the answer is to leave them alone. The HTTPS/SSL methods `sslSocketFactory()`, `trustManager()` and `hostnameVerifier()` exist on `AnthropicOkHttpClient.builder()`, but the system defaults are the recommended choice. Those defaults contain special optimizations, and modifying the implementations can lose them.

A client that keeps the defaults just omits the three calls:

```java
import com.anthropic.client.AnthropicClient;
import com.anthropic.client.okhttp.AnthropicOkHttpClient;

AnthropicClient client = AnthropicOkHttpClient.builder()
    .fromEnv()
    .build();
```